Support for Claude Platform on AWS in the Anthropic C# SDK is in beta and lives outside the main `Anthropic` package. Getting started involves three pieces: the `Anthropic.Aws` NuGet package, a workspace ID, and the platform's client class. The workspace ID goes in the client's `WorkspaceId` or in the `ANTHROPIC_AWS_WORKSPACE_ID` environment variable, and the class to use is `AnthropicAwsClient`.